**Which authentication schemes can the Claude Tag API manage?**

*What kinds of credentials can I create for a Bundle via the API, and do the settings nest under the type name?*

Four types can be added, updated and deleted through the Claude Tag API (beta, Claude Enterprise only): `bearer`, `basic`, `gcp_service_account_key` and `oauth2_jwt_bearer`.

The settings don't nest under the type name. Put the name in `auth.type`, and place that type's fields directly in `auth` as siblings of `type`. In Python, a Google service account `auth` argument looks like this:

```python
auth={
    "type": "gcp_service_account_key",
    "key": Path("service-account-key.json").read_text(),
    "scope": "https://www.googleapis.com/auth/devstorage.read_only",
}
```

Here `key` and `scope` sit at the same level as `type`. `Path` comes from `pathlib`.